**How many model replies can one turn go through before self-hosted Claude Managed Agents 0.20.0 stops it?**

For a turn that calls sandbox tools or custom tools, there is no such limit. That kind of turn doesn't stop at 500 model replies in 0.20.0, so it can keep running and keep spending. Anyone upgrading from 0.18.0 should stop treating 500 replies as a ceiling for these turns.

The control to use is a session budget. Give one to every unattended session, meaning any session that nobody is watching. Mind the unit when you set it: a budget's amount is in cents, so "500" is $5.